The WeInc connector, which makes and publishes websites from a Claude chat, requires a WeInc account. Creating one is free and is done at my.we.inc, and the user signs in once. WeInc's listing in the Claude marketplace states that making and changing sites is free. It also says that Claude asks the user before anything goes live.